A team dashboard lists every turn in an agent session, and people are confused by entries that nobody typed. Some came from background tasks finishing or from scheduled triggers. Gareth, who maintains it with the Claude Agent SDK for Python, wants to label real prompts differently from these injected turns.

Version 0.2.137 added a field for this to both `UserMessage` and `ResultMessage`: `origin: MessageOrigin | None`. It shows why a turn was initiated, distinguishing prompts the application submitted (`"human"`) from background-task notifications, scheduled triggers, peer messages and other turns injected into the session. The release also exported three types, `MessageOrigin`, `MessageOriginKind` and `TaskNotificationOriginSubkind`, which Gareth can use in his annotations. He reads `origin` on each `UserMessage` or `ResultMessage` to choose a label, and because the field may be `None`, his code handles that case too.